Engineers at a manufacturing company attach drawings and documents to their Claude chats. A developer has been asked to turn away certain uploads, and needs to know what a refusal actually does to the file.

Inference hooks, a Claude Enterprise feature, handle this through file checks. With file checks on, Anthropic sends the company's AI security server a file frame, a signed request about the uploaded file. The server replies with HTTP 200 and the same verdict body used for other frames. `{"action": "allow"}` lets the file proceed. `{"action": "deny"}` refuses that upload: Anthropic doesn't store the file or pass that copy to Claude.

Two limits matter here. A deny might not stop text that the app reads itself and sends along with the message. And unlike on other frames, the `deny_reason` explanation might not reach the member who uploaded the file.